Support tickets at a furniture-assembly guide service often read, "The generated instructions skipped a step." To investigate, the developer planned her own table that would log each message passing between the app and its agent.

Claude Managed Agents, a beta agent harness from Anthropic, already models this traffic. The application and the agent exchange events, which are messages such as user turns, tool results and status updates. The app sends a user's request as an event, and results come back through server-sent events (SSE).

The Managed Agents service keeps the event history, and the application can fetch it in full. When a complaint arrives, she can retrieve the history and read what the user asked, what the tools returned and which status updates were reported along the way.